Repricing a swap subtransaction that sits in a locked period in TRES Finance requires the user to open the period first. The sequence is to unlock with `deleteLockedPeriod`, make the repricing changes, and then lock the period again with `createLockedPeriod`. Claude's part is to warn the user when it finds such a subtransaction. This guidance appears under error handling in the tres-asc845-swap-reprice-skill, TRES Finance's ASC 845 swap repricing skill for Claude Code.